Pre-log history is the set of Access Transparency events that the Activity Feed serves without a leaf index (`transparency_log_leaf_index`, the event's position in the beta transparency log) on your verifier's first run. From then on, two rules hold. An event that had an index may never lose it. While your organization is enrolled, no event may newly appear without an index. A verifier checks both as part of re-checking what it saw on earlier runs.